# One Bedrock request in Java, PHP, Ruby and Rust

The four excerpts below send "Hello, Claude" to Claude Opus 5.5 with a 1024-token limit, through Claude in Amazon Bedrock's `bedrock-mantle` endpoint. They differ in how the client is built and where the AWS region comes from.

**Java** plugs `com.anthropic.bedrock.backends.BedrockMantleBackend` into the ordinary builder. No region appears in the code, because `fromEnv()` uses the default AWS Region provider chain.

```java
AnthropicClient client = AnthropicOkHttpClient.builder()
    .backend(BedrockMantleBackend.fromEnv())
    .build();

Message message = client.messages().create(
    MessageCreateParams.builder()
        .model("anthropic.claude-opus-5-5")
        .maxTokens(1024)
        .addUserMessage("Hello, Claude")
        .build()
);
```

**PHP** has a dedicated class and camel-case named arguments, `awsRegion` and `maxTokens`.

```php
use Anthropic\Bedrock\MantleClient;

$client = new MantleClient(awsRegion: 'us-east-1');
$message = $client->messages->create(
    model: 'anthropic.claude-opus-5-5',
    maxTokens: 1024,
    messages: [['role' => 'user', 'content' => 'Hello, Claude']],
);
```

**Ruby** also has its own class, with the snake-case keywords `aws_region` and `max_tokens`.

```ruby
require "anthropic"

client = Anthropic::BedrockMantleClient.new(aws_region: "us-east-1")
message = client.messages.create(
  model: "anthropic.claude-opus-5-5",
  max_tokens: 1024,
  messages: [{role: "user", content: "Hello, Claude"}]
)
```

**Rust** starts a builder from the environment, names the region explicitly, and passes model, messages and token limit by position. The call is awaited, and `message.text()` returns the reply text.

```rust
use anthropic::{
    platforms::bedrock_mantle,
    types::messages::{MessageCreateParams, MessageParam},
};

let client = bedrock_mantle::ClientBuilder::from_env()
    .region("us-east-1")
    .build()?;
let question = MessageParam::user("Hello, Claude");
let params = MessageCreateParams::new("anthropic.claude-opus-5-5", [question], 1024);
let message = client.messages().create(params).await?;
println!("{}", message.text());
```

All four use the same model string, `anthropic.claude-opus-5-5`. The endpoint accepts the same request body shape as the Claude API and uses standard SSE streaming.